Suppose a Claude Managed Agents agent declares an MCP server at `https://mcp.example.com/mcp` and should call it under its own identity. First find out whether the server accepts workload authorization grants (WAG). Its documentation is the place to check, and when you operate the server, accepting grants is yours to implement. With support confirmed and the server declared on the agent, that declared `https` address goes into the `wag` vault credential, in the field named `mcp_server_url`. WAG is in beta on the Claude API and requires requesting access.